**Getting an answer with no thinking**

For a reply with no thinking from Claude Opus 5 or Claude Haiku 5.5, keep the Messages API effort level (`output_config.effort`) at `high` or below, because `xhigh` and `max` produce a 400 error with thinking off. Then send the `"disabled"` type alone in the `thinking` object:

```json
"thinking": {"type": "disabled"},
"output_config": {"effort": "medium"}
```

No such effort limit applies when `"disabled"` goes to Claude Sonnet 5, Sonnet 4.6, Opus 4.8, Opus 4.7, Opus 4.6, Opus 4.5 or Haiku 4.5.